Dana volunteers on the board of a small food pantry, and December fundraising has landed on her desk. She has written plenty of emails but has never organized a giving push from start to finish, and she would like to watch someone work through one with an AI tool before she tries it herself.

Claude Academy has a tutorial for nonprofits on exactly this job. It is titled "Plan a year-end campaign with Claude," it covers nonprofit marketing, and the product it uses is Claude Cowork. The example follows an operations lead with no marketing staff and five hours a week to spend. Dana can read it at https://academy.claude.com/tutorials/claude-for-nonprofits-in-action-marketing and see how Claude Cowork is applied to planning a year-end campaign before she starts on the pantry's own.